After a long debugging session in Claude Code on the web, a QA engineer wanted to paste the whole exchange into a bug report. He copied it, pasted it, and found that some messages were missing. His fallback was to scroll and copy the conversation piece by piece.

There is a button for this case. Claude Code 2.1.348 (December 15, 2026) added a Copy conversation button to some cloud and Remote Control sessions in Claude Code on the web. It is offered when copying a long conversation misses some messages.

When his copy comes up short, he should look for Copy conversation and use it instead of stitching fragments together. The button was added to some sessions, not all, and it is tied to an incomplete copy of a long conversation, so he shouldn't expect to see it everywhere.